**Check the installed package before trusting denials**

Correct approval logic can still be undermined by an outdated dependency. Take a Python application on Claude Managed Agents whose event loop answers `"deny"` to a paused `run_tests` call. With an older `anthropic` SDK, the helper that executes custom tools can run that denied call regardless. Using the latest SDK is the guidance for avoiding this. The helper in question is the session tool runner, reached in the beta namespace as `client.beta.sessions.events.tool_runner`.